**From drawn frames to an optimized Slack emoji file**

Turning PIL drawings into an emoji-optimized GIF needs an object to collect the frames, a loop that produces them, and a save call that optimizes the output. The collecting object is set up first:

```python
from core.gif_builder import GIFBuilder
builder = GIFBuilder(width=128, height=128, fps=10)
```

Inside the loop, each frame is made with `Image.new('RGB', (128, 128), (240, 248, 255))`, drawn on through `ImageDraw.Draw(frame)`, and passed to `builder.add_frame(frame)`. The last step writes the file:

```python
builder.save('output.gif', num_colors=48, optimize_for_emoji=True)
```

This create, generate, save sequence is the core workflow of Anthropic's slack-gif-creator skill in anthropics/skills.